**Our stack is all Docker Compose. Do I run the secret store check from the folder beside the containers, like the host instructions show?**

Not with Compose. In a Docker Compose deployment of self-hosted Claude Managed Agents, `validate-store` runs inside the server's container, since the check of your secret manager setup has to happen where the server runs and with its environment. Use `docker compose exec` and the binary's full path:

```bash
docker compose exec cma-server /opt/cma-server/bin/linux_amd64/cma-server validate-store -config /etc/cma-server/config.yaml
```

That path is architecture-specific. On Arm, swap `linux_amd64` for `linux_arm64` and leave the rest as it is. The command creates a test secret under your prefix, reads it, and deletes it. Success is exit code `0` with a last line that says `pass`.